**Does the Zoom plugin for Claude have anything to help when the UI Toolkit misbehaves?**

Yes. The Zoom plugin is a partner-built Claude plugin in the anthropics/knowledge-work-plugins GitHub repository, meant for planning, building and debugging Zoom integrations. Its ui-toolkit skill contains a troubleshooting page titled "Common Issues", at `partner-built/zoom-plugin/skills/ui-toolkit/troubleshooting/common-issues.md`.

That page offers quick diagnostics for the Zoom Video SDK UI Toolkit (Web). It covers five problems: CSS that doesn't load, SSR or Next.js errors such as "window is not defined", sessions that don't join, a UI that renders blank or cropped, and the wish for granular UI components. Each one comes with a short fix, and some also list common causes.